Plumbers, HVAC companies, roofers, electricians, cleaning businesses and landscapers are the audience for one Claude marketplace plugin that handles office tasks such as lead replies and estimate follow-up. Its listing leaves the choice of mode to the business with the line "Do it once from a chat or keep it running as an automation." The plugin built for those six types of company is Zapier for Home Services.